**The wait tool and the system prompt**

The wait tool (`type` `wait_20261101`) gives Claude a way to wait for the result of an async tool call, a slow custom tool call whose output arrives later. When its entry is in `tools`, the Claude API might add a short paragraph to the system prompt. The paragraph isn't counted toward input tokens, yet it occupies some of the context window. An application neither writes nor parses it.

```json
{ "type": "wait_20261101", "name": "wait" }
```